Instructions for Claude, project instructions and skills can be used independently or in combination. Instructions for Claude are account-wide, project instructions apply only to chats within one project, and skills add specific behaviors or capabilities to conversations. A Claude user can rely on just one of these personalization features or use them together.